**Q: My habit from years of spreadsheet work is to grab everything up front and filter later. Any reason not to do that with Claude's financial data integrations?**

That habit works against you here. Claude's financial integrations can pull extensive datasets covering hundreds of metrics across many years. Asking for all of it wastes time, increases processing complexity and makes it harder to focus on what matters for your analysis.

Reverse the order. Decide on your analytical objective first, then request only the data that directly supports it. If the objective is comparing the operational efficiency of a few carmakers, for instance, you might ask only for automotive revenue and gross margins over the last 4 quarters. Targeted requests like that give you more manageable outputs and clearer insights.